`GET /v1/compliance/groups`, the Claude API's List Compliance Groups endpoint, accepts three query parameters, and all of them are optional. The `limit` parameter caps how many results come back, `name_prefix` filters groups by the start of their name, and `page` carries a pagination token from an earlier response. A request that sets none of the three is valid.